A city library is digitizing old newspapers with a text-recognition job that Claude starts and then pauses for. The pause is over, and the developer is unsure what to write back and in which order.

Async tools on the Messages API give Claude a `wait` tool for such pauses, and the application answers each `wait` call with a plain `tool_result`. Anthropic's Python loop chooses among three texts. Below, `late_results` are the final results of slow calls that have finished, and `running` tracks the unfinished ones:

```python
if late_results:
    wait_answer = "A result arrived."
elif running:
    wait_answer = f"No news. The wait ended after {held_seconds} seconds."
else:
    wait_answer = "No call is running."
block = {"type": "tool_result", "tool_use_id": call.id, "content": wait_answer}
```

The recognized text stays in its own `tool_result` under the slow call's id. In the `user` message, the results for the response's own calls, `wait` included, come first, and the late final results follow.